A genealogy research tool offers Claude Fable 5.1 (`claude-fable-5-1`) for untangling family records. Its developer is adding a "skip the reasoning" checkbox and tries to work out which Fable or Mythos version would honor it.

None of these six would. Each runs adaptive thinking, in which Claude determines when and how much to think, and a Messages API request can't turn it off:

| Version | Claude Fable | Claude Mythos |
| --- | --- | --- |
| 5.2 | `claude-fable-5-2` | `claude-mythos-5-2` |
| 5.1 | `claude-fable-5-1` | `claude-mythos-5-1` |
| 5 | `claude-fable-5` | `claude-mythos-5` |

The checkbox is better replaced with a depth choice. The `effort` parameter steers how deeply Claude thinks, and `output_config: {"effort": "low"}` selects the level with the least thinking. Always on doesn't mean every response has a `thinking` block, since Claude can skip thinking for a request that doesn't need it. The tool selects content blocks by `type`.